An online marketplace generates product blurbs with Claude Opus 5.6, and its listing card rejects anything past a fixed character count. Some blurbs arrive a little long, so the developer has been chopping off endings in code.

Claude Opus 5.6 can slightly overshoot a word or character limit. Because this limit is strict, the developer can add these sentences from Anthropic's sample text to the system prompt:

```text
When you're given a maximum word or character count, by the user or in these instructions, aim for about 70% of it, because your replies come out longer than you estimate. When you edit the user's own text or write a piece for a form or application, stay just under the limit instead.
```

With the full sample text, which also covers how long a limit lasts and safety information, nearly all replies in Anthropic's testing fit, and most landed about 20 percent under. Applications with loose limits should skip it.